A retailer's returns policy changes at noon while an agent is deep in a long customer-service run. The team lead wants to add the new rule as a standing instruction without starting over.

Claude Managed Agents provides the `system.message` event, which appends system-level guidance mid-session. It adds to the session's system context, while the agent's `system` field stays fixed. It holds 1–1000 text items. While the session is waiting on `requires_action`, it is accepted only trailing a tool result in the same request.

The model must support mid-conversation system messages. According to the docs as of the launch-your-agent repository's inventory refresh on 2026-09-21, those models were Claude Fable 5.1, Mythos 5.1, Fable 5, Mythos 5, Opus 5.5, Opus 5 and Opus 4.8. Other primary models reject the event, so the lead should check the agent's model first.